**Setup's finished and the tunnel works. Any reason to revoke the setup token if our proxy inspects TLS?**

*I'd rather keep it around in case we need it again.*

Revoke it. In a Claude Enterprise MCP tunnel, a forward proxy that intercepts TLS can read any setup token, and whoever holds a setup token can add or revoke a certificate authority (CA) on the tunnel. When the proxy inspects all connections, the connect token and your tunnel hostnames are readable to it as well. Someone with both the setup token and the connect token can impersonate the stack's own proxy, `mcp-proxy`, which is why the setup token should be revoked once setup is done.